**Q: We log why customers got disconnected from our app, using a strict enum for the reason. What happens with a value we never coded for? Throw?**

Map it to `other` instead of throwing. In Linked billing, `last_revoked_reason.type` tells your code why a connection ended. A connection is the record that ties a customer's Claude organization to their user profile in your organization. Any `type` value that your code doesn't recognize should be handled as `other`.

With a strict enum, make `other` the fallback case, so that an unfamiliar reason is logged in that bucket and parsing continues. Don't confuse this with the rule for the link state itself: an unrecognized `connection_status` type, or a `null` status, is treated as unknown. Claude Platform OAuth, which includes Linked billing, is a Beta Service, and its behavior can change.